**Q: I assume the Zoom plugin's webhook handler returns an error status for events it doesn't care about, or for users it isn't tracking?**

A: No, it replies HTTP 200 in every case. In the "User and Meeting Creation Chain" example of the Zoom plugin (Anthropic's knowledge-work-plugins repository), an Express handler at `POST /webhooks/zoom` reads `event` and `payload` from the body. For `user.activated`, it takes the ID from `payload.object.id` and looks it up in `pendingUsers`, the Map of users awaiting activation. Only a pending user gets its timeout cleared, its entry removed and its promise resolved with status `active`.

```javascript
app.post('/webhooks/zoom', (req, res) => {
  const { event, payload } = req.body;

  if (event === 'user.activated') {
    const userId = payload.object.id;
    const pending = pendingUsers.get(userId);

    if (pending) {
      clearTimeout(pending.timeout);
      pendingUsers.delete(userId);
      pending.resolve({ ...pending.user, status: 'active' });
    }
  }

  res.status(200).send();
});
```